**Study notes: the numbers from two financial deployments of AI agents**

*The term.* Anthropic's guide "Building Effective AI Agents" asks readers to think of an AI agent as a smart digital assistant. It works independently on complex business problems by using tools connected to real systems. At its core, the guide says, it is an evolution of large language models able to direct their own processes and tool usage autonomously in order to finish complex tasks.

*Figures for Coinbase, as reported in the guide.* The cryptocurrency exchange built agentic customer support systems powered by Claude.

- **$226 billion** was the quarterly trading volume that Coinbase managed.
- **Thousands of messages per hour** was the load that its agents handled.
- **99.99%** was the availability they maintained, which the guide called critical because customers need constant access to their funds.

*Figures for a retail bank, as cited in the guide.* AI agents transformed how the bank created credit risk memos.

- **Ten** different data sources used to be reviewed manually by relationship managers, a job that took weeks.
- **20 to 60 percent** was the range of productivity gains.
- **30 percent** was the cut in credit turnaround time.

*The condition attached.* The guide says that agents open up possibilities for organizations of every size and sector. It adds that implementation requires careful consideration of three things: architecture patterns, cost management and operational governance.